**Labelling Asana tasks and finding them again**

To see every Asana task that carries a given tag, a caller requests `GET /tags/{tag_gid}/tasks`. Putting a tag on a task, or taking it off, requires the tag's string identifier (its gid), sent as `tag` inside `data` to `POST /tasks/{task_gid}/addTag` or `POST /tasks/{task_gid}/removeTag`. When the tag does not exist yet, it is made from a `name` and a `workspace` in the `data` body, and the asana-api skill of Anthropic's claude-tag-plugins repository names `POST /tags` as the endpoint for that.